**Q: Mid-thread with Claude in Slack, three unrelated action items came up. Fastest way to split them out? And can I move the discussion itself to a clean thread?**

Claude Tag handles both from inside the thread you're in. To start several independent tasks, ask Claude to open a thread for each one:

```text
@Claude open a separate thread for each of these three action items.
```

To continue the current discussion in a fresh thread, run this command:

```text
!fork
```

Splitting matters because each thread runs its own session. Separate threads keep each piece of work reviewable on its own, while a thread that collects many tasks eventually grows past what one session can hold.